Before connecting his startup's CI system to Anthropic, Henrik drafted a long configuration with signing-key settings and replay protection spelled out, and he wonders how much of it is needed.

For the Claude API's Create Federation Issuer endpoint (`POST /v1/organizations/federation_issuers`), which registers a trusted OpenID Connect (OIDC) issuer, two body fields suffice:

```json
{"issuer_url": "https://token.actions.githubusercontent.com", "name": "github-actions"}
```

With `jwks` and `check_jti` omitted, the example response shows their defaults. `jwks.type` is `"discovery"`, meaning signing keys are resolved through OIDC discovery, and `check_jti` is `true`, meaning single-use replay protection is enforced. Two caveats apply. In discovery mode with no `discovery_base`, the issuer URL must be publicly reachable over HTTPS. Single-use enforcement covers only tokens carrying a `jti` claim, and tokens without one are accepted without it. The call requires an `org:admin` OAuth access token, not an Admin API key.